**From a seller's wording to a Common Room contact filter**

A vague request such as "engaged contacts" is not filtered on a guess: Claude is told to suggest a concrete filter and get confirmation. Clearer wording has set translations. Webinar attendance is found by activity type and date or by the segment holding the saved list; pricing-page visitors this week by web visits to /pricing over the last 7 days; high intent by lead score percentile, intent topics or the workspace's intent score; and "at ICP accounts" by organization filters matching who the company sells to. These mappings come from Common Room's contact-actions skill.